While setting up an MCP tunnel for a brewery's production-planning agent, an engineer creates a sign-in rule from the create-tunnel modal window in the Claude Console. The permission field will not change, and she wonders whether something is broken.

Nothing is wrong. The rule is a Workload Identity Federation rule, which lets a workload exchange its identity provider's JWT for a short-lived Anthropic token. When a rule is created from that modal window, the Console locks its `oauth_scope` to `workspace:manage_tunnels`.

This is the scope for the MCP tunnels API. A token that carries it can:

- create, list, and get tunnels
- register and archive CA certificates
- reveal and rotate the tunnel token
- archive tunnels

Her setup script can use the token for all of these operations. A request to an endpoint outside the token's scope returns HTTP 403.